After a museum switched audio-guide vendors, its exhibit-planning agent no longer needs the old vendor's token. A mistyped test token from launch week is stored next to it, along with logins that are still in use. The developer wants to retire just those two entries.

In Claude Managed Agents (beta), each entry is a credential inside a vault, the container of secrets that Anthropic manages for the developer. Credentials have their own delete and archive operations, distinct from each other and from the vault-level ones:

```
DELETE /v1/vaults/{vault_id}/credentials/{credential_id}            DeleteCredential
POST   /v1/vaults/{vault_id}/credentials/{credential_id}/archive    ArchiveCredential
```

She deletes the mistyped token and archives the old vendor's. Each request names both the vault and the credential. The Python and TypeScript equivalents are `client.beta.vaults.credentials.delete` and `client.beta.vaults.credentials.archive`.